Any security team can use three things Anthropic offers defenders today: Claude Security, the open-source reference tools, and practices coming out of its partner program. Access to Claude Mythos 5 is narrower, though Anthropic said it was working toward steadily widening it through a trusted access program. The initial partners are organizations maintaining critical infrastructure or world-critical software, where an attack that succeeded would be catastrophic. Anthropic calls this partner program Project Glasswing.